**Calling Get Review Notice with curl**

Get Review Notice, a beta Compliance endpoint of the Claude API, reads one review notice (a message from Anthropic to an organization) and can be called from a shell with curl:

```bash
curl https://api.anthropic.com/v1/compliance/review/notices/$NOTICE_ID \
    -H 'anthropic-version: 2026-10-21' \
    -H "Authorization: Bearer $ANTHROPIC_API_KEY"
```

`$NOTICE_ID` holds the `rvn_...` ID of the notice. `$ANTHROPIC_API_KEY` is sent as a bearer token in the `Authorization` header, and an Admin API key with the `read:compliance_review_cases` scope can make the call.